**Memory store permissions on Claude Models on Google Cloud (Anthropic managed)**

Six Google Cloud IAM permissions govern memory stores on Claude Models on Google Cloud (Anthropic managed): `memoryStores.create`, `memoryStores.get`, `memoryStores.list`, `memoryStores.update`, `memoryStores.archive` and `memoryStores.delete`. Four of them map to a single route each:

```
memoryStores.create   POST /v1/memory_stores
memoryStores.list     GET /v1/memory_stores
memoryStores.archive  POST /v1/memory_stores/{memory_store_id}/archive
memoryStores.delete   DELETE /v1/memory_stores/{memory_store_id}
```

The predefined role `roles/claude.viewer` has just the `get` and `list` permissions from this set. Both `roles/claude.user` and `roles/claude.admin` carry all six.